**Tracing one customer question through storage**

A shopper asks a paint-matching assistant which gray suits a north-facing room. The developer wants to know where that sentence and Claude's reply end up among the data in the company's bucket.

Enterprise Frontier Safeguards (EFS, in beta) has three data categories, and each treats the text differently:

| Category | Prompts and responses |
| --- | --- |
| Sealed Safety Data | Present, encrypted in Anthropic's format, together with model reasoning |
| Transcripts | Present, in a form the team can read |
| Safety Correspondence | Never present |

Safety Correspondence covers Safety Cases, Safety Notices, and the customer's Safety Case Responses. To reread the shopper's question, the developer needs a Transcript. The sealed copy is unreadable to the team even in its own storage, and a Safety Case only refers to related Transcripts.